**Annotated request: a museum guide on the Claude API, and how it could grow**

This Python SDK call asks `claude-opus-5-6` an open question and supplies a single tool:

```python
client = anthropic.Anthropic()

response = client.messages.create(
    model="claude-opus-5-6",
    max_tokens=4096,
    messages=[
        {
            "role": "user",
            "content": "Which textile exhibitions are opening in Lisbon this season?",
        }
    ],
    tools=[{"type": "web_search_20250305", "name": "web_search", "max_uses": 10}],
)
```

**Why web search fits.** The visitor named no page, so something has to be found first. The web search tool on Claude Platform searches the web, and it also cites the results, which lets the guide show where each listing came from. On a long-running turn the response might end with `stop_reason` set to `pause_turn`. The application then resends the conversation with the paused content as the assistant message, along with the same tools.

**If the visitor pastes a link.** A message such as "read this museum's visitor page" changes the need. The URL is now specific, and the web fetch tool is the one that fetches and reads content from specific URLs. What it retrieves is live web content, brought in to augment Claude's context.

**If the guide must produce an itinerary file.** File generation is one of three jobs that the code execution tool supports by running code. The other two are analyzing data, such as comparing ticket prices, and iterating on a solution until the schedule works. The Python or Bash code involved runs in a sandboxed container.

**If the guide gains tools for maps, tickets and transit.** When those tools should be discovered and loaded on demand, the tool search tool is the one to add.